# Decision guide: Messages Usage API or Cost API?

Anthropic's Admin API has two reporting endpoints for Claude API activity, both under `https://api.anthropic.com/v1/organizations` and both called with an Admin API key (`sk-ant-admin...`). The Messages Usage API (`usage_report/messages`) reports tokens. The Cost API (`cost_report`) reports financial data in USD. Each returns time buckets, fixed intervals of aggregated data whose size is set by `bucket_width`.

| Endpoint | `bucket_width` | Suited to | Max buckets per request |
|---|---|---|---|
| `usage_report/messages` | `1m` (1 minute) | High-resolution analysis | 1440 |
| `usage_report/messages` | `1h` (1 hour) | Medium resolution | 168 |
| `usage_report/messages` | `1d` (1 day) | Daily analysis | 31 |
| `cost_report` | `1d` (1 day) | The only option | 31 |

**You want to see when traffic jumped within a day.** Use the usage endpoint with `1m` or `1h`. The cost endpoint cannot go finer than a day.

**You want daily spending for a finance report.** Use `cost_report` with `1d`. One request covers up to 31 days.

**You want to know which model consumes the most tokens.** Query `usage_report/messages` with `"group_by[]": ["model"]` among the query parameters. Each result then names its model in the `model` field:

```python
params = {
    "starting_at": start_time.strftime("%Y-%m-%dT%H:%M:%SZ"),
    "ending_at": end_time.strftime("%Y-%m-%dT%H:%M:%SZ"),
    "group_by[]": ["model"],
    "bucket_width": "1d",
}
```

Here `start_time` and `end_time` are Python `datetime` values in UTC.

**Your organization uses Priority Tier.** Priority Tier is billed under a different model, so its costs never show up in `cost_report`. The usage endpoint lets you follow Priority Tier usage, but it does not give you the costs.